An operations team built an agent that updates configuration files by opening a desktop editor, clicking through menus and typing changes. It works, but each job crawls.

The cause is the tool choice. On Claude Platform, computer use (`computer_toolset_20260801`), which operates a full desktop, is the most general option and also the slowest, because Claude typically needs a fresh screenshot after each batch of actions. Narrower tools are preferable when they cover the use case, and computer use is for when nothing else fits.

Here the text editor tool (`text_editor_20250728`, name `str_replace_based_edit_tool`) reads and modifies files directly, and the bash tool (`bash_20250124`, name `bash`) runs test and build commands. For a task that stays inside a web browser, the browser use tool is the closer fit. The team can reserve computer use for GUI steps those tools can't reach.